Session event streaming in Claude Managed Agents (beta) supports twenty models, grouped here by family:

- Fable: `claude-fable-5-2`, `claude-fable-5-1`, `claude-fable-5`
- Mythos: `claude-mythos-5-2`, `claude-mythos-5-1`, `claude-mythos-5`, `claude-mythos-preview`
- Opus: `claude-opus-5-6`, `claude-opus-5-5`, `claude-opus-5`, `claude-opus-4-8`, `claude-opus-4-7`, `claude-opus-4-6`, `claude-opus-4-5-20251101`
- Sonnet: `claude-sonnet-5-6`, `claude-sonnet-5-5`, `claude-sonnet-5`, `claude-sonnet-4-6`
- Haiku: `claude-haiku-5-5`, `claude-haiku-4-5-20251001`

Two of these IDs carry a date suffix: `claude-opus-4-5-20251101` and `claude-haiku-4-5-20251001`.